**Where in the loop do I pick up a background compaction result?**

*I've submitted the compaction request to a thread pool in Python. When do I look at it, and what does the swap look like?*

Check at the top of every turn, and if the request has completed, swap before you send that turn's request. For background compaction (beta on the Claude API), with `pending` as the future and `sent` as the number of messages the request held:

```python
if pending is not None and pending.done():
    summary = pending.result()
    if summary.stop_reason == "compaction":
        history[:sent] = [{"role": "assistant", "content": summary.content}]
    pending = None
```

The slice `history[:sent]` overwrites only the messages that were summarized. The ordinary compaction loop replaces the whole history, while this version keeps everything appended later.